A tools engineer is writing a local MCP server that Claude Code starts as a subprocess over stdio. She wants its logs to record which session launched it and whether it is running under Claude Code at all.

Claude Code 2.1.154 began passing two values in the environment of stdio MCP server subprocesses: `CLAUDE_CODE_SESSION_ID` and `CLAUDECODE=1`. Her server can read both from its environment.

She also has a script that pipes the output of `claude mcp list`, and after updating it reports something new for a server defined in `.mcp.json`:

```
⏸ Pending approval
```

Version 2.1.154 changed `claude mcp list` and `claude mcp get` to show unapproved `.mcp.json` servers this way, instead of auto-approving and connecting to them when output is piped.